# Code review: a workspace folder list for Claude Desktop on 3P

A colleague proposed this value for `allowedWorkspaceFolders`, the managed key that lists the folders Claude can use in Claude Desktop on 3P (third-party):

```json
{
  "allowedWorkspaceFolders": [
    { "path": "%USERPROFILE%\\work" },
    { "path": "%OneDriveCommercial%\\Templates", "mode": "ro" },
    { "isDefaultSelected": true, "mode": "rw" }
  ]
}
```

**Entry 1 adds nothing.** The prefixes that expand per user are `~`, `%OneDrive%`, `%OneDriveCommercial%`, `%OneDriveConsumer%`, `%APPDATA%`, `%LOCALAPPDATA%`, `%USERNAME%` and `%XDG_DOCUMENTS_DIR%`. `%USERPROFILE%` is not among them, and an unsupported variable produces no folder. A supported variable that is unset also produces none, which matters for entry 2.

**Entry 2 promises more than `ro` delivers.** With `ro`, Claude can view the folder but not change it, yet in Code the limit falls mostly on file tools. On the device, shell commands can still modify the templates. Over SSH or in WSL, shell commands are partly limited only where Claude Code's sandbox runs, and Windows hosts enforce nothing. A device or SSH host with Claude Code managed settings limits only file tools in Code, unless those settings have `parentSettingsBehavior` set to `merge`. A read-only folder containing Claude's own data, such as the home folder, is enforced only in tasks. If the templates must not change, protect them with operating system permissions.

**Entry 3 lacks its required field.** Every entry needs `path`, an absolute folder path that covers subfolders. The other two fields are optional and valid here: `mode` accepts `rw` or `ro`, and `isDefaultSelected` puts the folder on the new-task page as a chip that users can remove and skips the trust prompt.